Leaving a workspace's recipient list empty doesn't silence its spending notice on Claude Platform on AWS, because the email falls back to the organization's **Email recipients**. Once addresses are added under **Workspace limits** in the Claude Console, they are the ones notified. The AWS Marketplace sign-up address gets a copy regardless of which list is used. These rules describe what happens when requests are stopped by a workspace spend limit, the monthly limit an admin sets for a single workspace.